Mei is building a web front end for a hosted research agent. Her loading spinner stops on a fixed timer because she doesn't know how to tell when a response has finished.

The HTTP server in the Claude Cookbook notebook "Hosting your agent" (May 22, 2026) marks the end explicitly. It sends every Claude Agent SDK message as two lines: `event: message`, then `data:` with the message as JSON. When the run is over it sends a closing event with nothing in its data line:

```
event: done
data:
```

Mei can watch this from a terminal, where `-N` disables curl's buffering so events appear as they arrive:

```bash
curl -N -s -X POST http://localhost:8000/sessions/demo-1/messages \
-H 'Content-Type: application/json' \
-d '{"prompt":"Tell me more about the second one."}'
```

Her client should parse JSON for `message` events, and stop the spinner on `done`, which has no JSON to parse.